**Surely a pause survives an upgrade? On 0.14.0 of self-hosted Claude Managed Agents I paused two sessions by hand, and I don't want either to resume.**

It may not hold. Sessions that were paused individually in 0.14.0 can run again after the upgrade. To keep one stopped, pause its agent, and do so before you upgrade.

That fix is broader than what you did originally. Pausing an agent stops all of that agent's sessions, including healthy ones. If your two sessions belong to different agents, you need to pause both agents, and every other session under them stops too. Check what else those agents are running before you decide.